Marcus leads platform engineering at a large logistics company that already buys its computing through existing AWS and Google Cloud agreements. His developers want an AI coding job in their GitLab pipelines, and he would rather run it on the cloud infrastructure the company already has. He also wonders whether developers would get a lesser tool that way.

Claude Code GitLab CI/CD, a beta integration maintained by GitLab, covers this case. For enterprise environments, Claude Code can run entirely on the organization's own cloud infrastructure instead of the Claude API, through Amazon Bedrock or Google Cloud's Agent Platform, and the developer experience stays the same.

On Amazon Bedrock, jobs assume an IAM role via OIDC, using an identity token that GitLab mints for each job, with no static keys. On Google Cloud's Agent Platform, jobs impersonate a service account via Workload Identity Federation without storing keys.